The monitoring tool at a furniture manufacturer came from a small vendor, and it appears nowhere among Anthropic's tracing partners. The developer of the company's assembly-instructions assistant has therefore started writing a script that copies request timings into the tool by hand.

He can drop the script if the tool accepts the OpenTelemetry Protocol (OTLP). Being a partner is not required: both the Claude API and the Anthropic SDK can send OpenTelemetry traces, the step-by-step records of requests, to any OTLP platform.

SDK tracing means installing the SDK and registering a tracer provider in code. API tracing means adding a destination in the Claude Console or with the Admin API. It takes Admin permission and works on the Claude API, Claude Platform on AWS and Claude Models on Google Cloud (Anthropic managed). A tool without OTLP support does not qualify.